**Streaming without assembling events yourself**

Developers using an SDK can stream a Resumable Messages request (Claude API, beta) and still work with an ordinary response shape, with no event handling to rebuild it. The object they read has the fields that a non-streaming response has, so a paused turn's `content`, `incomplete_content` and `stop_details` are found in their usual places. The SDK calls this object the final message, and Python code gets it from `stream.get_final_message()`.

```python
with client.beta.messages.stream(
    model="claude-opus-5-6",
    max_tokens=32768,
    messages=messages,
    resumption={"type": "enabled"},
    betas=["resumption-2026-10-08"],
) as stream:
    paused = stream.get_final_message()
```